**`content_expires_at` says December 21. Can I fetch the message again any time until then?** I'd rather skip storing copies.

Don't depend on it. In the Safety Cases API (beta), a flagged message can stop being readable before its `content_expires_at` time.

That time is set at most 28 days after the message's own `created_at`. For example, a message created at `2026-11-23T17:58:12.482913Z` can show `content_expires_at` of `2026-12-21T17:58:12.482913Z`. The count starts from the message, and leaving the Safety Case open adds nothing to it.

The safe routine is to read every message in the Safety Case's `transcripts` list as soon as the Safety Case arrives and save each one.